Mira writes firmware for garden sensors and switches between three projects a day in the Claude Code desktop window. She would like each project to look different so she can tell at a glance where she is.

Theme examples does this. It is a plugin in Anthropic's `claude-plugins-official` GitHub repository, under `plugins/theme-examples`, released under the Apache License 2.0. It offers twenty animated scenes painted behind the Claude Code desktop window, each drawn for a dark or a light window. Among them are a lagoon seen from above, a night reef, a koi pond, halftone sunrises, pen-plotter tides, paper gardens, a departure board and a starfield in braille dots.

A scene is chosen for a whole project or for one session. Mira opens each project in turn and runs:

```
/custom-theme <name>
```

Adding `session` at the end limits the choice to the current session.